The address spottercode.thoughtspot.app is where the ThoughtSpot plugin in the Claude marketplace connects. That link is made by a connector bundled with the plugin, which exists for searching ThoughtSpot's Visual Embed SDK, REST API v2 and developer guides. The connector is named Spottercode, and the full name of the plugin that contains it is ThoughtSpot Spottercode.